**`_meta` request metadata in MCP**

`_meta` is the request metadata defined by the Model Context Protocol (MCP), version 2026-07-28. It covers these fields:

- `io.modelcontextprotocol/protocolVersion`
- `io.modelcontextprotocol/clientInfo`
- `io.modelcontextprotocol/clientCapabilities`

Every request MUST include the required `_meta` fields, and the tool methods are no exception: both `tools/list`, which discovers a server's tools, and `tools/call`, which invokes one, need them. The tool request examples in the specification leave `_meta` out purely to stay short, so their omission does not make it optional.